**The Box connector for Claude**

Box appears in the Claude marketplace as a connector, an add-on that links Claude to content held in another service. Its listing carries the tagline "Find, analyze and create with Box content in Claude," and its purpose is to connect Claude to an organization's enterprise content in Box.

Finding comes first. A user can search for files, then select them or @-mention them so that they serve as context, meaning the material Claude draws on in the conversation. Analysis can reach past one file at a time, because users can ask questions across documents with Box AI.

Four families of files are named in the listing: Word, Excel, PowerPoint and PDF. Claude can work with supported files of these types, and according to the listing it preserves details such as formulas, charts and page layout while doing so. The claim is limited to supported files and is not stated for every file kept in Box.

Skills add guidance on top of the connection. They come in two kinds, general-purpose and industry-specific, and they guide common Box tasks and workflows. Three industries are named for these workflows: financial services, life sciences and legal. A user in one of those fields therefore has the connector for reaching Box content and skills for guiding the work done with it.